**Can Claude approve or pay a bill for me through Ceviche MCP once it finds one that's pending?**

It cannot. Every tool in Ceviche MCP, the connection that links Claude to a team's books on the Ceviche finance operations platform, is read-only. Through it, Claude cannot create, change, approve or pay anything in Ceviche. What Claude can do with a pending bill is report on it: you can ask which bills are waiting on approval and who they are waiting on, or how a bill was allocated across funds. Approving that bill, paying it or editing it is outside what the Ceviche MCP tools allow Claude to do.